When an upstream event such as a repository push reaches an MCP client, something has to decide what happens next, for instance whether to start a new agent turn. The client SDK's part is to pass each event along. The component that receives it and determines the response is the agent runtime, and this handoff is the reaction step of the MCP Events extension, which is in Beta.